**Judging helpfulness, completeness and safety with an extra API request**

To measure whether a response is helpful, complete, safe, faithful to its instructions or simply of good quality, a prompt evaluation can send the output to an AI model for review. Doing so takes one more API request on top of the one that produced the original output, and it offers great flexibility in what gets assessed. This technique is called a model grader in the Claude with Amazon Bedrock course on Claude Academy.